# Worked example: a Claude Code bug report on a third-party provider

Priya uses the Claude Code extension in VS Code, and her team runs it on a third-party provider instead of a first-party connection to Anthropic. Her Claude Code version is later than v2.1.284, and product feedback is on. She notices that a keyboard shortcut misbehaves and wants Anthropic to hear about it.

In the prompt box she types:

```text
/feedback A keyboard shortcut stopped responding in the prompt box
```

The problem report opens with her sentence already filled in, because text typed after `/feedback` prefills the report. Typing `/bug` would have done the same. Opening the report with these commands needs Claude Code v2.1.229 or later, which she has.

Before she writes anything more, the dialog tells her that nothing will be sent. That is the behavior on any third-party provider, and a user without Anthropic credentials gets the same result.

Priya adds detail and submits. Claude Code writes the report to her computer as a local archive under `~/.claude/feedback-bundles/`, redacting known API key and token patterns. This local save is the reason her version matters: it requires Claude Code v2.1.284 or later.

At this point Anthropic has received nothing. The archive stays on her machine until she delivers it, and she has two routes: send the file to her Anthropic account representative, or attach it to a support request. She opens a support request and attaches the archive from `~/.claude/feedback-bundles/`.